Changing or inspecting details of a Zoom user involves several separate scopes, each offered without a suffix, with `:admin` and with `:master`, according to the Zoom plugin's granular OAuth scopes reference in the anthropics/knowledge-work-plugins repository. Uploading a profile picture maps to `user:write:profile_picture`, and getting the user's permissions maps to `user:read:list_permissions`. Updating status, email and password map to `user:update:status`, `user:update:email` and `user:update:password` respectively.